Two runs of the same benchmark for a coding-help chat give different averages, and the developer can't decide whether sending only new messages to the Claude API helped. His report averages all calls together and drops any that went wrong.

To evaluate a message thread, the number to read is time to first token (TTFT) over the calls after each conversation's first, since those are the calls a thread moves. Failed continues (follow-up calls on the thread that couldn't go on) and retries must be counted in. A failed continue resends the whole conversation and is slower than no thread, so excluding it flatters the result.

Beside TTFT he should record request bytes per call. Seconds shift with traffic load, time of day and the network, while bytes vary far less, which makes them a steadier sign of how much upload the thread removed.